**CI/CD workflows in the Expo connector**

CI/CD workflows is a key feature of the Expo connector, which is listed on the Claude marketplace. CI/CD stands for continuous integration and continuous delivery. The listing describes the feature as the ability to "create, validate, run, and monitor Expo workflows and job logs," so the agent handles both the workflows and the logs of their jobs.